A developer at an online tutoring company is writing server code to manage video sessions and recordings with Zoom's Video SDK. She already has an OAuth client from an earlier Zoom project and wonders whether to reuse it.

The partner-built Zoom plugin in anthropics/knowledge-work-plugins addresses this in its rivet-sdk skill. The scenario called "Video SDK API Operations and Recording Workflow" uses a single Rivet module, `VideoSdkClient`, and its authentication is Video SDK JWT (JSON Web Token), not OAuth.

Her question touches a risk that the skill lists by name: the wrong credential type, meaning an OAuth client versus the Video SDK key/secret. The two are different credentials, so she should set the old OAuth client aside and confirm that she is configuring `VideoSdkClient` with the Video SDK key and secret.